**Q: I worry about getting penalized for paying too little during the year. Does the tax-season-organizer skill's quarterly example say anything about how much is enough?**

It does, in a part of the summary called the safe harbor note, which describes the payment level for avoiding an underpayment penalty. The example, from the tax-season-organizer skill in Anthropic's Small Business plugin, is set in 2025. Its note says total 2025 payments should be at least 100% of the user's 2024 tax. The threshold is 110% instead if 2024 adjusted gross income (AGI) was above USD 150,000.

The example does not supply the prior-year number. It tells the user, "Ask your accountant for that figure." The summary containing the note is also labeled "Not tax advice".